# Reply to a forum question: "My replies are blank, and can I drop old beta headers?"

> *Python, Claude API. After switching my MCP connector to the `mcp-client-2026-09-15` beta, my UI sometimes shows nothing. I also removed a tool mid-chat and want to stop sending its header.*

**The blank replies.** Your code probably reads `content[0]`. With `mcp-client-2026-09-15` (Claude API and Claude Models on Google Cloud (Anthropic managed)), a response for which the API fetched MCP server tool lists begins with `mcp_tool_listing` blocks, one per server fetched. The model's output comes after them. Filter them for display only:

```python
content = response_json["content"]
visible = [b for b in content if b["type"] != "mcp_tool_listing"]
render(visible)  # your UI function

messages.append({"role": "assistant", "content": content})  # unfiltered
```

The last line matters. When the assistant message goes back as it arrived, listing blocks included, later requests reuse that tool list instead of querying the server again. Every request that carries one of those blocks needs the `mcp-client-2026-09-15` header, so that header stays.

**The removed tool.** Under the `inline-tools-2026-09-15` beta, a `tool_removal` block in an appended `role: "system"` message withdraws a tool by reference. It does not take the earlier definition out of the history. If that definition has a dated tool `type` that requires a beta header, keep sending the header on all later requests of this conversation. The same is true of a tool you replaced with a new definition.

In both cases the header follows what the history contains: a listing block in one case and an old definition in the other.